A game studio has a Claude Managed Agents (beta) agent check hundreds of dialogue files for consistent character names. The developer has defined an outcome for the session with a `user.define_outcome` event and expects the work to be evaluated. Well into the job, no evaluation has begun, and she suspects the outcome was ignored.

The timing is expected behavior. The agent started a dynamic workflow run, a multi-piece job that the server carries out on session threads. When a session has an outcome defined, no evaluation starts while a run is running.

An evaluation can begin later. After the run's `workflow_run.status_ended` event, the server sends the agent an ending notice, and the agent takes a turn on it. That turn can start an evaluation. The studio's client should keep reading the session's event stream past `workflow_run.status_ended`, and shouldn't raise an alarm about a missing evaluation while the run is still running.